The Python SDK's `client.files.upload` method stores a local file with the Claude Files API and returns a file object. That object's `id` attribute is the `file_id`, the identifier that future API calls use to reference the file.

```python
uploaded = client.files.upload(
    file=("document.pdf", open("/path/to/document.pdf", "rb"), "application/pdf"),
)
file_id = uploaded.id
print(file_id)
```

The returned object has `downloadable` set to `false`, as it does for every file a developer uploads. Downloads are reserved for files created by skills or the code execution tool, so the uploaded PDF cannot be downloaded back.